**Q: Archived an environment yesterday. Now `claude --cloud` starts somewhere I didn't choose. Why?**

The archived environment was probably the one you saved with `/remote-env`, the Claude Code terminal command that sets the default cloud environment for sessions created from the CLI. Once that saved environment is archived, CLI cloud sessions start in the fallback environment, and they keep doing so until you pick a new default. Run the command again in your terminal and select another existing environment:

```text
/remote-env
```

Your new choice is saved to `remote.defaultEnvironmentId` in your user settings. Next time, switch the default before archiving so that no CLI session lands in the fallback environment.